CloudTrail data events, when turned on for a Claude Enterprise Frontier Safeguards (EFS) Amazon S3 bucket, record each delete that a role makes, naming the role and its source identity. Lifecycle expiry does not appear in them. Access within the account is a separate matter to weigh before sharing it: anyone there who can create IAM roles, or who has wide S3 and KMS rights, can read transcripts, review files and file metadata, delete files and cut off Anthropic's access.